`service.name`, `service.version` and `git.sha` are the resource attributes on every span that Office agents, the Claude add-in for Microsoft Office, export to a custom OpenTelemetry collector. Two of them are fixed: `service.name` is always `office-agent`, and `service.version` is always `1.0.0`. The third, `git.sha`, holds the build commit identifier.